**Q: All our KMS keys live in one central AWS account. Can a workspace on Claude Platform on AWS in a different account use one of them?**

It can't. A customer-managed encryption key (CMEK) on Claude Platform on AWS must sit in the same AWS account as the workspace it is attached to. The full set of requirements is:

- The key is an AWS KMS key. Google Cloud KMS and Azure Key Vault keys cannot be registered.
- It is a single-region key.
- It is in the same AWS account and the same region as the workspace.
- Its key policy grants access to the `aws-external-anthropic.amazonaws.com` service principal.

In your case, create a single-region KMS key in the workspace's own account and region, and add that service principal to its policy.